At a small architecture firm, Helen organizes the weekly design review, but a colleague hosts it. The firm's developer wants his Windows tool to take in the review's video frames and asks her what the meeting must allow.

For Raw Recording, the Zoom Windows Meeting SDK method that delivers raw data under local recording permission, the guide in the Zoom plugin for Claude sets one fixed requirement plus a choice. The meeting must have local recording enabled. On top of that, the user running the SDK must meet one of three conditions:

- The user is the meeting host or co-host.
- The host has granted the user local recording permission.
- The user joined with an OAuth app privilege token.

Any single condition is enough, but none of them replaces the setting. Helen should confirm that local recording is enabled, and then the tool needs one of the three.